**Q: I'm swapping Claude Haiku 4.5 for Haiku 5.5 and figured thinking is thinking. Same mechanism on both, yes?**

No, the two Haiku models use different thinking modes. Claude Haiku 4.5 has manual extended thinking: you set `thinking.type: "enabled"` and supply `budget_tokens` yourself. It does not use adaptive thinking, and it does not support the effort parameter at all.

Claude Haiku 5.5 uses adaptive thinking, in which the model decides how much to think and you steer that decision with effort. On the Claude API, effort defaults to `medium` for Claude Haiku 5.5. So the control changes from a token budget on the older model to an effort level on the newer one, and your thinking configuration deserves a review during the migration.